**`/ip-legal:matter-workspace close <slug>`**

`/ip-legal:matter-workspace close <slug>` archives a matter, meaning one client's or engagement's folder, in the ip-legal plugin of Anthropic's claude-for-legal repository. It confirms that `matters/<slug>/` exists, appends a "Closed" entry with today's date to `matters/<slug>/history.md` (the matter's event log), and moves the folder to `matters/_archived/<slug>/`. If the matter being closed was the active one, the command also sets the `Active matter:` line in the practice-level CLAUDE.md to `none — practice-level context only`.